**Is thread support on Google Cloud or Foundry a cut-down version?**

*In my experience, partner platforms lag behind. Do I get fewer models for Claude message threads there?*

You get the same list. Message threads, which keep a conversation on the server so each turn sends only new messages, are in beta through the Messages API on Microsoft Foundry and on Claude Models on Google Cloud (Anthropic managed). Status and model support match the Claude API and Claude Platform on AWS, and the beta header is `message-threads-2026-08-12`.

One related option has narrower availability. The only form of compaction at a token threshold that threads accept (`compact_20260112` with `pause_after_compaction` set to `true` and no `instructions`) is available on the Claude API, Claude Platform on AWS and Claude in Microsoft Foundry.